Step 2 (Protocol Foundation) of the clinical-trial-protocol skill in the anthropics/healthcare GitHub repository includes numeric targets in its quality checks. The Schedule of Activities table should be comprehensive, with 20-30 rows and 12-20 columns. Inclusion criteria should number 10-15 detailed items with specific values. Exclusion criteria should number 15-30 detailed items and cover all categories. Claude is told to verify these before finalizing the protocol foundation.